**`CLAUDE_CODE_RESTORE_CONFIG_FROM_BACKUP` in Claude Code**

`CLAUDE_CODE_RESTORE_CONFIG_FROM_BACKUP` is the Claude Code variable associated with falling back on a backup of the configuration. Two messages accompany that fallback:

```text
Restored <path> from <backup>
Claude Code couldn't restore <path>, so this run uses a backup
```

The first reports that the file at `<path>` was restored from the named backup. The second reports that restoring did not succeed, so the current run relies on a backup.